An instructional coach is checking the data file behind a leveled math lesson. She wants to know where the subject, the standard and the opening scenario are recorded, and whether the standard may be paraphrased.

Anthropic's `k12-lesson-differentiation` skill writes its content into a file called `differentiation.json`, and its math reference maps these fields as follows:

```markdown
- `shared.subject`: `"Mathematics"`
- `shared.standard_code` / `shared.standard_text`: the CCSS-M standard, verbatim
- `shared.anchor_task`: the shared problem context / hook
```

So the subject is set to the exact string `"Mathematics"`. The standard's code goes in `shared.standard_code` and its wording in `shared.standard_text`; the CCSS-M math standard is entered verbatim, with no paraphrase. The field `shared.anchor_task` holds the problem context or hook shared across the lesson. The mapping decides content and which page carries it, never layout.